Hold off on creating user profiles and ask your account team first: that is the rule for Enterprise Frontier Safeguards (EFS) on any cloud platform. A developer on Claude Platform on AWS falls under it too, because that offering is one of the cloud platforms. The steps for covering an entire application with one approved user profile, known as the whole-application path, are meant for Claude Platform itself.